Pointing an existing agent at an older Claude model can turn working requests into 400 errors when the conversation uses async tools. Any of these triggers the error on such a model: the wait tool in `tools`, a `tool_result` with `status: "running"` (a running result), or a follow-up `tool_result` for a call that was already answered (a late result). The fix is to choose a model that supports the feature on the Messages API, which means Claude Opus 4.8 or a newer model, such as `claude-opus-5-6`.